The `speed` parameter was added to Messages in version 0.135.0 of the Anthropic TypeScript SDK, released on 2026-10-15, together with `usage.speed`. A second change in that version concerned spend limits: the SDK began to return a Console organization's usage-tier spend cap as a spend limit, and that spend limit is read-only.